An administrator used to attaching encryption keys workspace by workspace on Claude Platform will find a different model on Claude Enterprise. There, protection spans the entire organization, and a second key cannot be added alongside the first: the organization can have only one. Both models belong to Anthropic's customer-managed encryption keys (CMEK), the feature in which your own key wraps the data keys that encrypt stored data.